A team building a warehouse inventory assistant has chosen Amazon Bedrock to run its agent. A developer finds a colleague's script that uploads stock-counting instructions through an Anthropic upload call, and she plans to reuse it. Her fallback idea is to keep the instructions in a GitHub repository.

Neither route is how Bedrock delivers this material. The instructions are skills, meaning reusable, filesystem-based resources that give an agent domain expertise in Claude Managed Agents. Skills are supported on Amazon Bedrock in beta, but there agents get their skills from folders. The Skills API, which handles custom skill uploads, is not involved, and neither is a GitHub repository.

She should therefore supply the stock-counting procedures to the agent through folders. The guide titled Claude Managed Agents for Amazon Bedrock explains that setup.